Search a Go codebase for `github.com/anthropics/anthropic-sdk-go` to find what must change on the way to Claude API version `2026-10-21`. Every matching import, including subpackages such as `github.com/anthropics/anthropic-sdk-go/option`, needs to begin with `github.com/anthropics/anthropic-sdk-go/v2`. With the imports rewritten, fetch the module:

```bash
go get github.com/anthropics/anthropic-sdk-go/v2
```

These two steps upgrade the project to version 2.0.0 of Anthropic's Go SDK. Skip them for Amazon Bedrock calls to Claude models numbered 4.6 or lower, where the new API version is unavailable.